When a specific team needs to learn Claude Cowork for its own workflows, the training should be built around a task the team really does, not a demonstration. An executive sponsor is involved, and the content is tailored to that team. Participants receive workflow templates they can adapt, plus the skills (instruction sets for specialized tasks) and plugins (packages of skills, connectors and subagents) that match their function. This training format is known as department-level enablement.